**Q: I'm writing an internal history of our tooling. When did Claude Code first let you build your own specialist helpers, and could you pick a model for them from day one?**

Those helpers are custom subagents, agents you create for specialized tasks. They arrived in Claude Code 1.0.60 on July 24, 2025, and you got started by running `/agents`. Choosing a model was not part of that first release. Two follow-ups came within a week. Version 1.0.62 (July 28, 2025) added @-mention support with typeahead, so typing `@<your-custom-agent>` invoked a custom agent. Version 1.0.64 (July 30, 2025) then added model customization, which let you specify which model an agent should use.